**Q: I assumed project analytics would be `client.Organization.Analytics.Projects.List` in the Anthropic Go SDK, sitting right next to Users and Skills. Is that right?**

No, chat project analytics are nested deeper. In the Anthropic Go SDK (anthropic-sdk-go), you go through `Apps` and then `Chat`: the method is `client.Organization.Analytics.Apps.Chat.Projects.List`. That chain mirrors the endpoint it calls, GET /v1/organizations/analytics/apps/chat/projects. The params type spells out the same nesting as `anthropic.OrganizationAnalyticsAppChatProjectListParams`, while the item type is shorter: the page you receive is a `*pagination.PageCursor[anthropic.AnalyticsProjectActivity]`, returned alongside an `error`.

```go
// query is an anthropic.OrganizationAnalyticsAppChatProjectListParams
page, err := client.Organization.Analytics.Apps.Chat.Projects.List(ctx, query)
```